Typing the repository address from memory, Felix is about to add a Claude client to his Go weather-alert bot for sailing clubs. He isn't sure he has the path right.

The Anthropic Go SDK is the library for calling the Claude API from Go, and its path ends in `/v2`. Felix creates a module and fetches the SDK with that full path:

```bash
mkdir claude-quickstart && cd claude-quickstart
go mod init claude-quickstart
go get github.com/anthropics/anthropic-sdk-go/v2
```

The suffix belongs in the import statement too:

```go
import "github.com/anthropics/anthropic-sdk-go/v2"
```

Inside the code, the package is still referred to as `anthropic`, as in `anthropic.NewClient()` and `anthropic.ModelClaudeOpus5_6`. His program lives in `main.go`, and he starts it from the module directory:

```bash
go run .
```